**I don't have a lawyer at all. Does the regulatory-legal plugin suggest where to find one?**

Yes. If you say during setup that you have no regular attorney access, the cold-start-interview skill of the regulatory-legal plugin (`anthropics/claude-for-legal`) names your professional regulator's referral service as the fastest starting point. That means the state bar in the US, the SRA/Bar Standards Board in England & Wales, the Law Society in Scotland, Northern Ireland, Ireland, Canada and Australia, or your jurisdiction's equivalent. The skill notes that many offer free or low-cost initial consultations. Small businesses are also pointed to local law school clinics and, in the US, SCORE mentors, while individuals are pointed to legal aid organizations, which cover many practice areas.